**Manual tool handling in the Anthropic Ruby SDK**

Manual tool handling is the approach in which your code deals with Claude's tool calls itself. Pass tool instances to `client.messages.create` through `tools:`, then check whether `message.stop_reason` equals `:tool_use`. If it does, pull the call out of `message.content` by grepping for `Anthropic::Models::ToolUseBlock`, execute your logic, and send a `tool_result` back to continue the conversation. `GetWeather` below is an `Anthropic::BaseTool` subclass.

```ruby
message = client.messages.create(
  model: "claude-sonnet-5-6",
  max_tokens: 1024,
  messages: [user_message],
  tools: [GetWeather.new]
)

if message.stop_reason == :tool_use
  tool = message.content.grep(Anthropic::Models::ToolUseBlock).first
  # Execute your tool logic here
  # Then send tool_result back to continue conversation
end
```